**Combining the text editor tool with other Claude tools**

*My Claude API agent already has a few tools, and now I'd love for it to edit files too. Can the text editor go in the same request, or does it have to be the only tool?*

It can share the request. The text editor tool works alongside other Claude tools, with two things to check.

First, match the tool version to the model you are calling. Versions are dated types such as `text_editor_20250728`.

Second, budget for the additional token usage of every tool in the request, not just the editor. The editor's share, with `text_editor_20250728`, is 974 input tokens on Claude 4.7 and later models and Claude Mythos Preview, or 745 on Claude 4.6 and earlier models.